The control plane in Claude Managed Agents means creating and updating agents and environments. Under the recommended workflow the `ant` CLI handles it: definitions live in version-controlled files and `ant apply` syncs them. Its counterpart, the data plane, means sessions started with the stored agent ID, and that part belongs to application code, for example a TypeScript service calling `client.beta.sessions.create`.